**`after_id` and `before_id` in the Claude for Government Compliance API**

`after_id` and `before_id` are the paging parameters of the Claude for Government Compliance API, and both take opaque cursors from an earlier response. `after_id` continues from where the previous page left off and is set to that response's `last_id`. `before_id` pages in the other direction and is set to that response's `first_id`. A request cannot combine the two.

```http
GET https://<claude-for-government-host>/gateway-api/v1/compliance/activities?after_id=<last_id>
x-api-key: <your-compliance-api-key>
```